A developer-productivity team wants a weekly tally of how often Claude reaches into the company's connected services during Cowork and Claude Code work. Their prototype searches assistant prose for service names and miscounts badly.

Block names give a cleaner signal. The Claude Compliance API's local session messages endpoint returns Claude Enterprise organizations the transcripts of sessions on users' machines. Cowork and Claude Code call each connector (MCP server) tool under its own name, and that name is the `name` of the `tool_use` block:

```
mcp__<server>__<tool>
```

The tally can select `tool_use` blocks whose `name` starts with `mcp__` and group them by server and tool.

Apply this to sessions whose `product_surface` is `cowork` or `claude_code`. It finds nothing for `claude_science`, because Claude Science calls connectors from code run through its `repl` tool and names no block after a connector.